**Q: We've got a pile of backend APIs, and I assumed the plan in Anthropic's single-agent-loop-kit was to give the agent a separate tool for each of them. Right?**

No. The kit's tool spec template, `skill/templates/tool_spec.md`, says: "One tool per thing the user wants done, not one per API." The unit for a tool is the user's goal. That is also the first field of the template, which asks what the user wants when the tool gets called.

Several APIs can sit behind a single tool. The spec has a field for them, **APIs it wraps**, where you list the APIs in call order. If finishing one user request takes three API calls, you write one spec for one tool and list those three calls in the order the tool makes them.